**Onboarding Note: The Analyzer's Second Job**

You will be running `/claude-api hillclimb` on our Claude-powered app, so here is the part that differs from a normal round. Usually an analyzer subagent reads failing transcripts, and we change the artifact, meaning the content under tuning. Once the test score plateaus, one round gives the analyzer a sorting task and makes no content edit.

Spawn a new analyzer for it, with the same isolation as in regular analysis. Its scope is every failure still left in the train split, and it reads each transcript until the root cause is clear. The result is a count per bucket, and the bucket decides what we do:

- **Artifact gap:** carry on with content rounds.
- **Grader disagreement:** correct the grader, then re-grade all variants.
- **Harness / infra:** repair the harness.
- **Structural:** rearrange the artifact.
- **Variance:** report the best so far, and offer more reps (repeated runs) or a new target.

Pay particular attention to structural signs that span rounds. One is a review finding that returns again and again. Another is a dimension, for instance one provider or one language, that underperforms whatever feature we aim at. The remedies are organizational: put duplicated facts in a single table, divide a monolith file, or mend the routing.

Record the counts in that round's `vN/change.md`, which normally holds the content diff. Then tell the user how many of the remaining failures are not artifact gaps and what each cluster needs. Work proceeds bucket by bucket from there, without another content round aimed at all the failures together.